`--plugin-dir` in Claude Code accepts a parent folder as well as a single plugin's directory. If a plugin and the plugin it depends on both sit inside that parent folder, one flag is enough, and Claude Code loads the folder as a folder of plugins so long as it isn't a plugin itself. Claude Code v2.1.265 or later is required. With both plugins inside `./plugins`:

```bash
claude --plugin-dir ./plugins
```